**Q: Is there a way for my morning setup script to pop open Claude Code inside VS Code? The editor might not be running yet.**

Have the script open this URL, which works with the Claude Code VS Code extension:

```text
vscode://anthropic.claude-code/open
```

It opens a Claude Code tab and suits both scripts and shell aliases. If VS Code isn't running, VS Code starts first, so your script doesn't need a separate launch step. If VS Code is already open, the tab appears in the focused VS Code window. On macOS, for example, the command is `open "vscode://anthropic.claude-code/open"`.